**Q: I copied my `PreToolUse` deny JSON into a `PermissionRequest` hook in Claude Code. Aren't the formats the same?**

They share the `hookSpecificOutput` wrapper, but the fields differ. `PreToolUse` uses `permissionDecision` (allow, deny, ask, or defer) with `permissionDecisionReason`:

```json
{
  "hookSpecificOutput": {
    "hookEventName": "PreToolUse",
    "permissionDecision": "deny",
    "permissionDecisionReason": "Database writes are not allowed"
  }
}
```

`PermissionRequest`, which answers a permission request on the user's behalf, uses `behavior` inside a nested `decision` object and has just two values, allow and deny:

```json
{
  "hookSpecificOutput": {
    "hookEventName": "PermissionRequest",
    "decision": {
      "behavior": "deny"
    }
  }
}
```

Remember to change `hookEventName` to match the event.